Choosing between 64,000 and 128,000 tokens of room per turn is the last open item for a telescope-control software team's coding agent. This setting is the output cap, and Anthropic tested both values on an internal set of about 130 repository tasks.

Claude Fable 5.2 at `high` effort solved 77.4% at 64,000 and 78.2% at 128,000. Claude Opus 5.5 at `medium` solved 75.6% and 68.9%. Each figure is a single run, and different versions of the grading code scored the two models. The Claude Opus 5.5 drop looks like an argument against the larger cap, but none of its attempts was cut off at either value, so the cap does not explain the difference. The team should not read that drop as harm from 128,000, and can compare both values on its own repository tasks.